The Claude Cookbooks repository (anthropics/claude-cookbooks on GitHub) sets two prerequisites for contributors who want a development environment. The first is Python 3.11 or higher. The second is a package manager, which can be either uv or pip. The repository's CONTRIBUTING.md marks uv as the recommended choice and lists pip as the alternative.